**The "…" menu on a user's card says "Managed by your identity provider." I've always switched accounts off from the Users page in the Claude for government admin portal. Where do I do it for this person?**

Do it in your directory. When the **…** menu on a user's card in the organization admin portal shows **Managed by your identity provider**, the **Users** page is not the place to change whether that account is active. The rule covers both directions: you deactivate the user in the directory, and you reactivate them in the directory if they return.

For users whose menu doesn't show that message, **Deactivate** and **Reactivate** are selected from the **…** menu on the card, and **Show deactivated** under **Filters** brings deactivated accounts into the list.